**Q: I've avoided adding MCP servers to Claude Code because I believed every tool definition gets loaded into context up front. Is that right?**

Not by default. MCP servers connect Claude Code to external services, and their tool definitions are deferred by default. Claude Code loads a definition on demand through tool search.

The servers still use some context before that point. Until Claude uses a specific tool, the tool names and the server instructions consume context, but nothing more from those tools does. To check what is taking up space in your own session's context window, run:

```
/context
```